**Claude for Government reaches general availability**

Claude for Government became generally available, Anthropic announced in an item titled "Claude for Government is now generally available." The same announcement covered two more products at a different stage: Claude Code CLI and Claude for Microsoft 365 were also available, but in early access. The item appears under the Government heading of the Claude Resources page.